**`id`, `type`, `bundle_id` and the other fields returned for a Claude Tag entry**

`id` on a Claude Tag domain entry starts with `apr_`, and `type` is always `bundle_domain` (read with `_type()` in Java). `bundle_id` gives the ID of the Bundle. `read_only` is a boolean that is `true` for a read-only entry. `created_at` and `updated_at` are RFC 3339 timestamps for when the entry was added and last changed, spelled `createdAt` and `updatedAt` in Java and PHP, and `CreatedAt` and `UpdatedAt` in C# and Go. Responses include these alongside `match` and `action`. The Claude Tag API is a beta for Claude Enterprise organizations only.